**`anthropic.mcp_tool_use <tool>`**

`anthropic.mcp_tool_use <tool>` is the OpenTelemetry span for each use of an MCP tool, and it appears in three places. In the Anthropic SDK, it covers a tool from an MCP helper that the Messages tool runner or the session tool runner runs. On the Claude Messages API, it covers a tool from the MCP connector. Managed Agents also produces it; there, a failed connection to the MCP server means the span name has no tool name in it.